Priya is building a meeting recorder and has to tell Zoom which kinds of meeting content her app wants: sound, camera feeds, shared screens, live text or chat. She needs the number for each kind.

Zoom RTMS, the protocol whose server sends meeting media to a client, names these kinds in the `MEDIA_DATA_TYPE` enum. The RTMS data types reference in the rtms skill of the Zoom plugin for Claude (anthropics/knowledge-work-plugins, `partner-built/zoom-plugin`) defines each one as a bit flag, a value with a single bit set:

```
AUDIO       1    0x01
VIDEO       2    0x01 << 1
DESKSHARE   4    0x01 << 2
TRANSCRIPT  8    0x01 << 3
CHAT        16   0x01 << 4
ALL         32   0x01 << 5
```

`DESKSHARE` is the screen share. Since every type has its own bit, Priya can merge several of them into one number with bitwise OR.